**`period_to_date_spend` in a `spend_summary`**

`period_to_date_spend` is a string field of the `spend_summary` row in a Claude API spend limit increase request. It gives the member's spend so far in the current period as a non-negative decimal in the minor unit of `currency` (cents for USD). Metered usage is not rounded to whole cents, so the value may carry up to three decimal places, as in `"12050.5"`. It reads `"0"` when the spend reading is temporarily unavailable.